A part has to meet requirements for envelope, mass, load, cost and manufacturability, while its engineers may be free to change things such as wall thickness, rib count, hole pattern or material. Between those requirements and those freedoms lies a range of possible designs rather than a single answer. That range is called the design space, the term that gives its name to design-space-explore, the Claude for Manufacturing skill that generates CAD variants in Autodesk Fusion.